**Telling where a remote session is in its lifecycle**

Whether a Cowork session in an Anthropic-managed cloud environment is `active`, `paused`, `archived` or `failed` comes from the product surface that owns it, and the Compliance API adds a short-lived `pending` state to that set. Each entry from List remote sessions (`GET /v1/compliance/apps/sessions/remote`) reports its state in the `status` field. A parser for this field needs a fallback: when a string outside those five arrives, the client should record an unknown state and carry on instead of raising an error.